Products, variants, taxonomy, packaging requirements and parents are the subjects named in the tools Claude has for product data on a ShipBob account. Seven tools cover them, with products and taxonomy getting two each:

```
products-get-product
products-get-product-by-productid
products-get-variants-by-productid
products-get-taxonomy
products-get-taxonomy-by-id
products-get-packaging-requirement
products-get-parent-by-id
```

All seven belong to the ShipBob connector, an integration in the Claude marketplace that is built and maintained by ShipBob and included for every ShipBob merchant.